The `expansion-kickoff` skill, which belongs to the employment-legal plugin in Anthropic's claude-for-legal repository, names in its description the situations it is meant for. It should be used when someone says "we're hiring in [country]", "expansion to [country]", or "first hire in [country]", where [country] stands for the place in question. Each of these phrases signals that international expansion planning for a new country should begin, which is the skill's job.